A developer calling the Claude API who wants Claude to reach an outside service uses the MCP Connector, which is how connectors work through the API. Connectors also work in Claude Code, Claude Desktop and Claude itself. For a person on an iOS or Android device with Claude Mobile, or working in Cowork, Claude or Claude Desktop, the type offered to every user is the web connector. Every Claude Desktop user also has a second option, desktop extensions.